**How does Claude know where it stopped if I only return complete blocks?**

*Chatty question, sorry! I'm reading about Resumable Messages, and it bugs me that the half-finished paragraph never goes back to the API. Won't it just vanish?*

It won't, because the resumption token represents it. In the Resumable Messages beta, the token that comes with a paused response stands for the incomplete block. Your resuming request carries the complete blocks and that token, with nothing taken from `incomplete_content`. The Claude API replays incomplete blocks on its own side when you resume. An interrupted text block is then delivered whole: the output written before the pause and the new output arrive together in one block, so your half-finished paragraph is part of it.